Digging through the Anthropic Java SDK's classes, a developer on a library catalog search tool finds a handy public helper that appears in no guide and plans to call it from twenty places. Her reasoning is that anything marked public is safe until the next major release.

That assumption fails here. The SDK generally follows SemVer 2.0.0, the convention under which breaking changes wait for a major version, but it allows two kinds of backward-incompatible change in a minor version. One covers library internals that happen to be public yet were never intended or documented for outside use, which describes her helper exactly. The other covers changes that are not expected to affect the vast majority of users in practice.

She builds on documented methods such as `client.messages().create(...)` instead, and runs the catalog tool's tests before accepting even a minor upgrade of `anthropic-java`.